Between two eval runs of a Claude-powered warehouse picking assistant, a teammate upgraded dependencies and stubbed out the stock-lookup tool. The developer can't tell whether the new score reflects the prompt change or the altered setup.

Eval hill-climbing (iterating on a Claude app against a fixed eval) guards against this with an environment fingerprint, recorded along with the baseline run of the unmodified app. It covers five things:

- the repo commit
- the lockfile hash
- local patches or stubs
- disabled tools
- the model id

Before each round's run, the fingerprint is checked again. If it has changed, the step is to re-baseline, because the comparison is broken either way. Here both the lockfile hash and the stubs differ, so the unmodified app needs a fresh run over the full set before the candidate's score can be compared to anything.